When a company name fails to resolve in S&P Global, three alternatives are available: the alias listed in `references/sector-seeds.md`, the legal entity name, or the `company_id` used directly. The failure shows up as an empty or error response from `get_info_from_identifiers`, which indicates that S&P Global has no such name. This fallback is part of the identifier pre-validation in funding-digest, a skill of the S&P Global plugin in Anthropic's anthropics/financial-services repository.